A clinic manager in Michigan wants to send a colleague a link to a single chapter of the state's Medicaid provider manual and cannot find one. The state Medicaid policy checklist in the fraud-detection skill of Anthropic's anthropics/healthcare repository explains why: Michigan's MDHHS publishes its Medicaid Provider Manual as one monolithic PDF of about 23 MB, issued quarterly. Chapters exist only as internal bookmarks within that file, so there are no per-chapter URLs.

The checklist's "PDFs" column shows 1 for Michigan. The manager has to share the whole document and point to the bookmark. It is indexed at https://www.michigan.gov/mdhhs/doing-business/providers/providers/medicaid/policyforms/medicaid-provider-manual, and the checklist notes that curl, the command-line download tool, works for fetching it.